Raising `max_tokens` to a large value can make a Python call to the Claude API fail when that call is not streamed. The SDK estimates how long the request will run, and it refuses non-streaming requests expected to exceed roughly 10 minutes, because a connection that sits idle gets dropped. The refusal surfaces as a `ValueError`. It does not apply when the code passes `stream=True`, uses `messages.stream()` or sets `timeout` explicitly.